**Can sessions use STS, IAM, or CloudFormation as the Agent Proxy?**

*Our sessions work on infrastructure templates, so I was planning to allow CloudFormation, plus STS and IAM, on the self-hosted Agent Proxy's cloud identity entry. I already block the `credentials` type. Any problem?*

Yes, all three belong outside that list. An `aws_credentials` or `gcp_access_token` entry in the proxy's secrets file sends sessions' calls as the proxy's own cloud identity. Identity services such as STS and IAM, along with AWS CloudFormation, must not appear in such an entry's `allowed_hosts`.

Setting `SELF_HOSTED_AGENT_PROXY_BLOCK_DANGEROUS_CLOUD_CALLS`, the variable that holds types like `credentials`, doesn't lift this requirement, since its blocks are best effort. The risk is that sessions could read the proxy's cloud secrets or get cloud credentials that work outside the proxy.